**Q: OpenShell demo in claude-quickstarts: what network access does a sandbox get?**

One rule's worth. In this NVIDIA OpenShell demo for Claude Managed Agents, the `network_policies` part of `policy.yaml` lets `/usr/local/bin/ant` and the processes it starts send six method and path pairs to `api.anthropic.com:443`. Those six routes are the ones that the worker, `ant beta:worker run`, calls for an agent with no skills and no memory store, and `policy.yaml` says what each one is for.

The rule sets `enforcement: enforce`, which blocks any other request to that host. OpenShell's default is `audit`, which logs a violation and lets the request through.